**Agreeing on an approach before Claude Code edits anything**

Suppose a public API needs rate limiting and the developer wants to see the approach before a single file changes. The opening request asks Claude Code how it would add the feature and says plainly not to change anything yet. Claude's proposal is then read over and corrected through ordinary back-and-forth. Only after that does the developer change modes and say "do step 1" to begin implementation. This ask, review, then execute pattern is how plan mode is used, entered with a double press of Shift+Tab.